Size checks for images bound for Claude come in two kinds, and they don't map to the same platforms. A check that each base64-encoded picture is at most 5 MB belongs in code for Amazon Bedrock and Amazon Bedrock (bedrock-runtime), the only two with that figure noted. A check on the combined size of the Messages API request belongs in code for those two plus Claude Models on Google Cloud (Google managed), since all three have a lower total request size for vision.